An agency's Mac and Windows laptops run Claude Desktop with Claude for Government and have automatic updates on, but the network team's policy blocks one of the hosts that the update feed uses. The desktop administrator is considering reinstalling by hand for every release.

On macOS and Windows, while automatic updates are on, the network must allow the hosts listed under Auto-updates in Required egress paths, Claude Desktop's list of outbound hosts. When the network blocks an update feed host listed there, an alternative exists, and it takes two steps:

1. Allow `releases.claude.com` in place of the blocked feed host.
2. Have a tenant administrator or organization owner turn on the **Check for updates on releases.claude.com** switch on the Config page.

The administrator files a firewall request for the first step and asks the tenant administrator for the second.